**Two Code Mode questions: is there a cap on how much of a file a script can read, and can my script define its own `sleep`?**

Claude Code 2.1.329 addressed both. On reads, Code Mode now refuses a script's read of a line range larger than 256 MiB, because a read of that size could consume gigabytes of memory. The release also fixed reads of very long lines timing out.

On names, a script may declare its own `log`, `preview` or `sleep`. Code Mode used to refuse a script that declared any of those three, and 2.1.329 changed it to run such scripts.